A freight company is adding buttons to its operations console so dispatchers can start, halt and resume the agent work that summarizes shipment delays. The developer has to know what access each button requires on Claude Models on Google Cloud (Anthropic managed).

That work is set up as a deployment, and deployments have eight Google Cloud IAM permissions: `deployments.create`, `deployments.get`, `deployments.list`, `deployments.update`, `deployments.archive`, `deployments.run`, `deployments.pause` and `deployments.unpause`. Four of them match an action route by name:

```
POST /v1/deployments/{deployment_id}/archive   deployments.archive
POST /v1/deployments/{deployment_id}/run       deployments.run
POST /v1/deployments/{deployment_id}/pause     deployments.pause
POST /v1/deployments/{deployment_id}/unpause   deployments.unpause
```

These actions have permissions of their own, separate from `deployments.update`. Among the predefined roles, `roles/claude.user` and `roles/claude.admin` hold all eight, so `roles/claude.user` powers every button. A display-only console can use `roles/claude.viewer`, which holds just `deployments.get` and `deployments.list`.